**Self-managed hosting as an unresolved issue**

Running mission-critical agents on a company's own cloud infrastructure, and managing them in-house, was an arrangement that one Claude customer wanted to improve on. The customer was Canto, whose software helps thousands of organizations organize, find, and share brand content. Its CEO, Wain Kellum, told Anthropic in a "Voice of the CEO" interview that Canto was searching for better ways to host and operate such agents. He listed this alongside governance, guardrails, and security as work still in progress.